**Our load test fired the same Claude API request a hundred times with prompt caching on. How should the input charges look for call 1 versus calls 2 to 100?**

Call 1 is billed at full cost. Prompt caching lets the Claude API reuse context that an earlier request already sent, and on the first request there is nothing to reuse yet. The saving shows up on the later calls that repeat the cached context, and it applies only to the cached portion of each one. Anything outside that portion gets no cache discount.

As a rough guide, the cached portion comes out about 90% cheaper. Treat that as a ballpark: the price of a cache read differs by model, so no single percentage holds for every model you might test.